Priya rents a small cloud instance to host a hobby recipe site and wants a coding assistant on it. Partway through installing Claude Code, the terminal prints `Killed` and drops her back at the prompt:

```text
Setting up Claude Code...
bash: line 183: 34803 Killed    "$binary_path" install ${TARGET:+"$TARGET"}
```

On Linux, that word usually points at the out-of-memory (OOM) killer, which terminated the `claude install` step because the system had no free memory left. Small VPS and cloud instances run into this often. The Claude Code install script reports the cause and exits with code 137. The line number and process ID differ by release and run, so her numbers need not match the example. Her next step is to free memory or add swap space, then run the installer again.